An IT administrator at a research lab maintains the shared workstations. A scientist has asked for an add-on that replays Claude's file changes, and the administrator needs to know which version to have installed and whether any keys or settings must be prepared.

The add-on is Replay Theater, a Claude Code mod from anthropics/claude-code-playground. It requires Claude Code 2.1.287 or later, where mods (plugins with a hooks module) load by default. Two other version numbers describe its history: it was built and tested on 2.1.280, and `claude plugin validate` passes on 2.1.285.

It also needs a terminal. The pane is placed inline above the prompt, or docked to the right in the fullscreen layout. The mod needs no environment variables or configuration, so there are no settings to prepare.